**Reading one entry closely: a masked activity in the Compliance API Activity Feed**

A request made with a parent organization's key returned an entry with these fields (others omitted):

```json
{
  "created_at": "2026-11-02T09:15:00Z",
  "organization_id": null,
  "type": "trusted_device_enrolled",
  "actor": {
    "type": "user_actor",
    "email_address": "user@example.com",
    "ip_address": "0.0.0.0",
    "user_agent": "UNKNOWN"
  }
}
```

Start with `organization_id`. It is `null` because enrolling a trusted device belongs to the member's account. Alongside email-link sign-ins, social sign-ins, and sign-outs, the account-level group holds `account_deleted`, `trusted_device_enrolled`, `trusted_device_credential_rotated`, `trusted_device_revoked`, `step_up_authentication_succeeded`, `step_up_authentication_failed`, `step_up_credential_enrolled`, and `claude_user_settings_updated`. For the last type, an entry that does carry an `organization_id` belongs to that organization, and the account-level rules leave it alone.

Suppose the parent organization has not verified `example.com`. The feed records account-level activities only for members on verified domains, so the entry's existence needs explaining, and the date explains it. Members on other domains could still be recorded until about 17:00 UTC on November 13, 2026, and entries from that period were not removed.

The actor fields come last. `0.0.0.0` and `UNKNOWN` are placeholders that the feed returns for an account-level activity recorded for a member on an unverified domain. Had the type been `claude_user_settings_updated`, every `previous_value` and `current_value` would read `null` as well. Verifying `example.com` would bring back most of these details, with no promise of all.

The same reasoning marks two places where no such entry will be recorded: for members on a domain nobody in your organization can verify, such as `gmail.com`, and for an organization without a parent organization.